**Two admin questions: where did the "Web" setting for Claude Code go, and can Claude Tag connect to Pylon's EU host?**

Both are covered in the Claude Code 2.1.277 changelog. The admin Claude Code setting that was labeled "Web" was renamed "Cloud sessions", so look for it under the new label. The redundant read-only Mobile row that sat beneath it was removed at the same time.

For Claude Tag, the Pylon credential preset in access bundles was changed so that admins can point it at Pylon's EU host.